Speculative prompt caching is a pattern for the Claude API, published by Anthropic in the Claude Cookbook on May 15, 2025. It reduces time-to-first-token (TTFT), the delay between sending a request and receiving the first token of the answer. The application warms up the prompt cache while the user is still formulating a query. By the time the question is submitted, the large context that it refers to is already cached, and the API can generate the response from that warm cache.